**RBAC Group `name` is not uniqueness-enforced**

The `name` of an RBAC Group in the Claude API is not uniqueness-enforced. When Update RBAC Group (`POST /v1/organizations/rbac_groups/{rbac_group_id}`) sets a new name, that name does not have to differ from the names of other groups. The value still has a minimum length of 1 and a maximum length of 255. This endpoint is available to Claude Enterprise organizations only and cannot modify groups that an identity provider provisioned (source type `"scim"`).